A team building a spreadsheet formula helper runs a side-by-side test of Claude Opus 4.5 and Claude Opus 5.6, changing only the model name. A reviewer asks whether both models were set to work equally hard. They were not, because the requests left the effort parameter unset and its default on the Claude API varies by model.

Claude Opus 4.5 supports effort and defaults to `high`. Claude Fable 5.2 also defaults to `high`. Claude Opus 5.6, Claude Sonnet 5.6 and Claude Haiku 5.5 default to `medium`. The test therefore compared `high` on the old model with `medium` on the new one. Setting effort explicitly in each request makes the level a deliberate choice. On models with adaptive thinking, such as Claude Opus 5.6, effort steers how much the model thinks.